**Troubleshooting theory-of-change diagrams drawn by Claude in chat**

Claude can draw a program's theory of change, the causal chain from inputs to impact, as boxes joined by clickable arrows that reveal assumptions. These entries cover common problems with the result.

**The diagram shows boxes but no assumptions.**
The wording of the prompt is the likely cause. A plain "draw my theory of change" tends to return a static diagram of boxes with no stress-test. Add the question "where are the weak links," which is what gets you clickable arrows with an assumption under each.

**The chain feels generic.**
Claude can work from just a sentence or two, but you can give it your own framing. Paste your formal logic model or a paragraph from a grant narrative, and Claude builds the chain from that. A version made from a loose description still has value, because starting vague often exposes assumptions you didn't know you held.

**Claude rated an arrow strong, but you have doubts about it.**
The assumptions Claude surfaces are a reading of your program and not a verdict, so check each against what you know. Tell Claude what you have seen, and the note under that arrow can be rewritten around your evidence.

**Your subject isn't a nonprofit program.**
Nothing about the phrasing is limited to nonprofits. Asking Claude where the weak links are works on any chain of cause and effect, including a policy argument, a product strategy, or anything else whose steps sound right but haven't been pushed on.